While preparing to offer Anthropic's safeguards program, the admin at a meeting-notes product pulls the company's paperwork and finds two things: a Business Associate Agreement (BAA) with Anthropic and Legacy Zero Data Retention (ZDR). A colleague suggests simply declaring the existing organization clear of health data and moving on.

That shortcut is ruled out. A company that has both a BAA and Legacy ZDR uses Enterprise Frontier Safeguards (EFS) on Claude Platform in a new organization. It doesn't confirm that its current organization is free of protected health information (PHI). The instruction covers both channels: the confirmation in the Verification Portal (portal.anthropic.com) and a confirmation given through the account team.

The admin leaves the PHI confirmation for the current organization alone and sets up EFS in a new one. Such a confirmation rules out HIPAA readiness for the organization it applies to.